# Review: a team's Claude Tag cheat sheet

A teammate drafted four tips for using Claude Tag, Claude in Slack. Each one needs a correction.

> "React with 👎 to make Claude stop replying in a thread."

The emoji reaction has no muting effect. Muting comes from the thumbs-down *button* that appears, beside a thumbs-up button, on some of Claude's replies. Selecting it stops Claude from posting in that thread, and Claude confirms with a notice that opens `:mute: Claude is muted in this thread`.

> "After a thumbs-down, always send `!unmute` before asking again."

Sending `@Claude !unmute` in the thread does bring Claude back, but it is optional. An @-mention carrying your next request unmutes the thread too. When the goal is a fixed answer, mention Claude and state what was wrong, which handles both in one message.

> "`!fast` only works once Claude has joined the thread."

That is true in direct messages, where the command works only inside a thread Claude is already working in. In a channel thread Claude hasn't joined, `@Claude !fast` starts the thread's session in fast mode (faster output, higher per-token cost) and switches a non-Opus model to the newest Opus model you can use. The following request is then fast from the beginning, provided that Opus version supports fast mode.

> "Run `!fast off` in new threads to be safe."

With no session in the thread, Claude replies `No session is running here, so there is nothing to switch.` New thread sessions begin at standard speed, so the step is unnecessary. If you enabled fast mode at the channel's top level, send `@Claude !fast off` at the top level.